**Anthropic Human Review: Console save versus API attach**

Anthropic Human Review is always off with Enterprise Frontier Safeguards (EFS, beta), leaving the review of Safety Cases to your own team. How it gets turned off depends on your method. Saving the workspace in the Claude Console does it for you, and the change can take up to 2 hours. An Admin API attach of your Google Cloud Storage bucket doesn't do it alone, so that request's settings must include the second entry below (Python):

```python
inference_data_privacy = {
    "safeguards_storage": {
        "type": "external",
        "external_storage_id": "estrg_01SDCCSbTxrXDpWc1phhtcfK",
    },
    "human_review": {"type": "disabled"},
}
```